**Q: Claude Agent SDK, 403 when continuing an old conversation that was created under a different org. Will switching models get around it?**

A different model won't help. In the Claude Agent SDK and in Claude Code, continuing a conversation from another organization can cause a 403 error on any model. What fixes it is a credential from the organization the conversation came from: a sign-in, Workload Identity Federation settings, or a Developer API key belonging to that organization. Unset any key or token from another organization first, since it can override your other credentials. If you can't access the original organization at all, start a new conversation.